**Starting a Claude Code plugin that stays loaded across sessions**

Flags such as `--plugin-dir` load a plugin for a single Claude Code session. For a plugin under development that should be present every time, have Claude Code generate it in `~/.claude/skills/`, where it loads at session start provided your administrator hasn't blocked plugins in that directory. The shell command that does this is `claude plugin init` followed by a name:

```bash
claude plugin init my-tool
```

You get `~/.claude/skills/my-tool/` with a root `SKILL.md` and `.claude-plugin/plugin.json`. The next session loads it as `my-tool@skills-dir`; running `/reload-plugins` loads it immediately.